A university librarian is writing a short handout for life science researchers on ways to look up papers posted ahead of peer review. She wants to name exactly which tools Claude gains once it is connected to the servers that host those papers.

The bioRxiv Connector, listed as "bioRxiv" in the Claude marketplace on claude.com, gives Claude access to the bioRxiv and medRxiv preprint servers. Preprints are research papers posted before peer review, here in the biological and medical sciences. The connector provides eight tools:

- `search_biorxiv_publications`
- `search_by_funder`
- `get_categories`
- `get_preprint`
- `search_published_articles`
- `search_publisher_articles`
- `search_preprints`
- `get_content_statistics`

Five of the eight names begin with `search_` and three begin with `get_`. For the handout, she can copy these names as written and note that the marketplace listing has an "Add to Claude" link.